Ask the Anthropic account team for directions, and begin from AWS, when linking an AWS account that needs either of two things. One is zero data retention (ZDR); the other is Enterprise Frontier Safeguards. In both cases the usual route for platforms that send user profile IDs to Amazon Bedrock, starting under **Linked accounts** at `portal.anthropic.com`, is replaced by a link started on the AWS side.